A front-end contractor for a cooking school finds that his JavaScript module starts before the video library has finished loading, so the class page breaks.

For the Zoom Video SDK for web, the troubleshooting guide in the partner-built Zoom plugin for Claude (anthropics/knowledge-work-plugins) supplies a helper that waits for the `WebVideoSDK` global:

```javascript
function waitForSDK(timeout = 10000) {
  return new Promise((resolve, reject) => {
    if (typeof WebVideoSDK !== 'undefined') {
      resolve();
      return;
    }
    const start = Date.now();
    const check = setInterval(() => {
      if (typeof WebVideoSDK !== 'undefined') {
        clearInterval(check);
        resolve();
      } else if (Date.now() - start > timeout) {
        clearInterval(check);
        reject(new Error('SDK failed to load'));
      }
    }, 100);
  });
}

await waitForSDK();
const ZoomVideo = WebVideoSDK.default;
```

It resolves at once if the global exists and otherwise polls every 100 ms. Once the timeout passes, `10000` by default, it rejects with "SDK failed to load". After the wait, the code reads `ZoomVideo` from `WebVideoSDK.default`.